**Reach of allowing a version past Claude's security scan**

Allowing a version past skill and plugin security scanning in Claude Enterprise is not a personal exception. It applies to everyone in the organization who has access to that skill or plugin. When the allowed version is an update waiting to replace an earlier one, members receive the update. For these reasons, read the files first, and allow a version only if you trust its source.